**Our finance team wants to lock last month's Claude Enterprise costs. I assumed the numbers freeze a day or so after month end. Which date is safe?**

There isn't one. The cost and usage endpoints of the Claude Enterprise Analytics API have no fixed date after which a month's values are final, and figures you already fetched can change later. The delay you have in mind concerns first availability: data typically shows up within 4 hours of the usage it describes, and it might take as long as 24 hours. Passing the 24-hour mark doesn't make a value permanent. This freshness model is also separate from the one for the engagement and adoption endpoints, which publish per-day snapshots on a 1-day lag. Build your reporting so that it can fetch a period again and pick up revised values.